Wei, an Owner of a Claude Enterprise organization, wants to be generous and attach the whole engineering department to a role that carries an Anthropic-issued program. The role editor responds with a warning: "This role will exceed the member cap of … for the … grant. Everyone in this role will lose access until the member cap is restored."

Some grants, the programs Anthropic issues to an approved organization, limit how many members they can cover. The consequence of going over is broad: everyone in the role loses access until the count is back within the cap, including people who had access already. To fix it, Wei reduces the members in the groups of the roles that have this grant. A member cap, when a grant has one, is among the requirements listed in the grant's section under Organization settings > Grants.